The clinical-trial-protocol skill in Anthropic's anthropics/healthcare repository closes its 12-section protocol with these six headers:

```
# 7. STUDY INTERVENTION
# 8. STUDY INTERVENTION DISCONTINUATION AND PARTICIPANT DISCONTINUATION/WITHDRAWAL
# 9. STUDY ASSESSMENTS AND PROCEDURES
# 10. STATISTICAL CONSIDERATIONS
# 11. SUPPORTING DOCUMENTATION AND OPERATIONAL CONSIDERATIONS
# 12. REFERENCES
```

The skill's completion summary notes that Section 9 includes AE/SAE (adverse event and serious adverse event) reporting and that Section 10 includes the sample size.